**Worked example: an unregistered illustration sold on a marketplace**

Suppose a company finds a seller offering copies of its illustration on Etsy and on the seller's own website. The company has never registered the US copyright. Its counsel runs the cease-desist skill from the ip-legal plugin in Anthropic's claude-for-legal repository:

```
/ip-legal:cease-desist --send
```

Because the copyright is unregistered, the skill calls for an `[SME VERIFY]` flag: filing suit may not be possible without registering first, and this must be checked before the letter threatens litigation. The skill's reasoning is that US suits require registration for filed claims, and that statutory damages and fees depend on pre-infringement registration.

Next Claude asks for the conduct in specifics rather than adjectives. Counsel supplies the seller's platform handle (who), samples of the accused copy (what), the listing and the website URL (where), the date first observed and the earliest documentable use (since when), and screenshots and receipts (evidence). A watch-service hit or customer confusion reports would also count as evidence.

When remedies come up, counsel keeps the demand in proportion to the harm. The skill warns that an overbroad demand becomes evidence of bad faith should the matter be litigated.

Etsy is one of the marketplaces the skill lists, alongside Amazon, eBay, Alibaba, TikTok Shop, AliExpress, Walmart Marketplace and Shopify-hosted storefronts. Claude is therefore instructed to flag the platform's IP-infringement reporting path as a quicker and cheaper parallel route that requires no cease-and-desist letter and no litigation. The skill says takedowns often resolve in days, whereas a letter lets the infringer sell through stock during negotiation, so it recommends both. Here the letter would cover the seller's own site, which the platform report cannot reach. The pre-send brief records whether the takedown is filed, queued, or declined and why.